**Step-by-step outline: the path to a team-tuned environment on Amazon Bedrock**

The Code with Claude San Francisco session titled "From Code to Orchestration: Building with Claude in Amazon Bedrock" was described as covering three tasks in 45 minutes. They appear below in the order that the session description gave them, each with what the attendee works with and what the task was meant to produce.

1. **Get Claude Code running.** The attendee works with Claude Code and Amazon Bedrock. In the description's words, the task is to "stand up Claude Code in Amazon Bedrock."

2. **Add the team's conventions.** The material here is the set of conventions that the attendee's own team follows. CLAUDE.md is what the attendee uses to teach those conventions to Claude Code.

3. **Convert routine work.** The last task starts from the attendee's everyday workflows. The description said attendees would "turn your everyday workflows into reusable agent skills," so an agent skill in this session is a workflow put into a form that can be used again.

Two of the three tasks draw on material specific to the attendee: the team's conventions and the everyday workflows. The remaining task concerns the platform, which was Amazon Bedrock.

The description named one outcome for the whole 45 minutes. It told attendees that they would leave with an agentic development environment on Amazon Bedrock that was both working and tuned to their team. That outcome was the session's stated aim, as published on claude.com.